**Q: Capacity planning question from an ops person: does Claude Fable 5.2 draw on the same rate limit as our existing Fable traffic, and are there service gaps to know about?**

Claude Fable 5.2 (`claude-fable-5-2`) has its own rate limit on the Claude API. It is separate from the pool that Claude Fable 5.1 and Claude Fable 5 share, so budget 5.2 traffic apart from the two older models.

Two gaps matter for planning. First, Claude Fable 5.2 has no Priority Tier, and staying on Claude Fable 5.1 won't get you one, because 5.1 lacks it too. Second, structured outputs on Claude Fable 5.2 are not available in a CMEK organization, so check whether yours is one before depending on that feature.